Claude 3.5 Sonnet was priced in Anthropic's October 8, 2024 Message Batches API announcement at $1.50 per million input tokens and $7.50 per million output tokens for batch processing. Anthropic described the model at the time as "our most intelligent model to date" and listed a 200K context window for it.